Three commands in the IP Counsel Plugin of Anthropic's claude-for-legal repository handle enforcement work:

```
/ip-legal:cease-desist [context]
/ip-legal:takedown [context]
/ip-legal:infringement-triage [context]
```

The first covers sending a cease-and-desist letter or triaging an inbound one, with the approval routing that the user's CLAUDE.md practice profile requires. The second covers DMCA takedowns in three forms: sending one, responding to a received notice, or drafting a counter-notice. The third assesses whether an infringement is worth pursuing and how.